Dele is rolling out Claude Desktop at a manufacturer in two stages. Twelve engineers test it first, and nobody else should get in. Next quarter, 2,000 employees follow, and he has no intention of typing 2,000 invitations.

The Enterprise Admin Console, the Anthropic-hosted way to manage Claude Desktop 3P (Claude Desktop connected to the company's own inference provider), handles each stage differently. For the pilot, Dele keeps the default **Invite only** setting, so only the people he invites can join the organization. For the wider rollout, he uses JIT or SCIM provisioning, which lets people join at their first sign-in or syncs them from the company directory. Either route replaces individual invitations. Single sign-on is recommended but optional, and if Dele uses it, he sets it up before inviting even the first twelve engineers.